From a shell, a Claude Enterprise organization can fetch an RBAC Group's members with one curl command. The key travels in the `Authorization` header after the word `Bearer`, and the group's ID goes into the URL on `api.anthropic.com`:

```bash
curl https://api.anthropic.com/v1/organizations/rbac_groups/$RBAC_GROUP_ID/members \
    -H 'anthropic-version: 2026-10-21' \
    -H "Authorization: Bearer $ANTHROPIC_API_KEY"
```

This command calls the Claude API's beta List RBAC Group Members endpoint, which no other kind of organization can use.